**How far had Pratham's Anytime Testing Machine already got, and why was it hard to scale?**

The Anytime Testing Machine (ATM), Pratham's automated practice assessment system, had already seen substantial use through Second Chance, the nonprofit's program for young women who dropped out of school and are preparing for India's 10th-grade board exam. The Claude case study on Pratham reports that it had reached more than 4,000 learners and auto-graded roughly 8,000 assessments across six Indian states.

Two problems made it challenging to scale. Grading could be inconsistent, and Pratham had no structured way to measure accuracy against curriculum standards.